**Q: Does it really matter how I split my MCP server's operations into tools? It's the same functionality either way.**

It matters more than most people expect, according to the `build-mcp-server` skill in Anthropic's mcp-server-dev plugin. Every MCP server exposes tools, and the skill's stated reason for caring how they are carved up is that "tool schemas land directly in Claude's context window." The schemas that describe each tool's parameters therefore take up space there.

The skill gives this choice its own step, Phase 3, and offers two patterns. A small action space, under about 15 operations, gets one tool per action. A large API with dozens to hundreds of endpoints gets a search tool and an execute tool instead.